**At what moment does Claude actually see what a shell command printed? Line by line as it runs?**

Not line by line. Claude's bash tool has no streaming of command output. The sequence has three steps:

1. Claude replies with a `tool_use` block that names the command.
2. Your application runs the command in its own bash session.
3. Your application sends the output in a `tool_result` block in the next request.

Step 3 is the only point at which output reaches Claude. While `pytest && coverage report` is still running on your machine, for example, none of what it prints is visible to Claude until your application makes that next request with the result.